**State diagram for a tool call: which states are terminal?**

I'm modelling async tools on the Claude Messages API as a state machine.

**Answer:** The `status` field of a `tool_result` block has three values, and two of them are terminal:

- `running` is the open state. The call is still going and accepts more results.
- `completed` is terminal: the call has ended.
- `failed` is terminal too: the call has ended with an error, and the block's `content` must be non-empty text.

Only a first result of `running` makes a call async. A first result with no `status` is final whatever its text says, so nothing can be sent for that call afterwards. Running results need Claude Opus 4.8 or a newer model; older models return a 400 error.